Tomás teaches high school biology and has a PNG of a cell diagram on his laptop. He wants Claude to describe it through LlamaIndex, and he has started sketching his own helper function to open the file and package it for the model.

LlamaIndex already has a loader for this step. The Claude Cookbook "Multi-modal" notebook, dated March 8, 2024, reads a local image with `SimpleDirectoryReader` from `llama_index.core`:

```python
from llama_index.core import SimpleDirectoryReader

image_documents = SimpleDirectoryReader(input_files=["prometheus_paper_card.png"]).load_data()
```

The file path goes into the `input_files` list, and `load_data()` returns the image documents, which are the objects that `AnthropicMultiModal` (LlamaIndex's image-understanding class for Anthropic models) receives. Tomás swaps `prometheus_paper_card.png` for his diagram's file name in this Python code and drops his helper. The notebook then passes `image_documents` to the `complete` method of `AnthropicMultiModal`.